Seventy percent is the implementation rate given for AI-powered fixes in Anthropic's case study of a code review company. The number describes how often fixes produced by the AI end up being implemented. It was reported by CodeRabbit, whose platform uses Claude to review code for development teams, and the case study states it as a "70% implementation rate of AI-powered fixes."